Enterprise Data Controls leaves a Claude workspace on Anthropic-managed storage. That is what chiefly separates it from Enterprise Frontier Safeguards (EFS, in beta), which writes Sealed Safety Data to storage that the customer owns and therefore counts as Zero Data Retention (ZDR). On Claude Platform, an organization using Enterprise Data Controls still has two options for additional control over its data: it can use a customer-managed key, and it can turn off Anthropic Human Review.